**Q: I've got a Python service and a TypeScript app running on Bun, and both need Claude. Which packages do I install?**

For the Python service, install `anthropic` from PyPI. That is the Anthropic Python SDK, its latest version is `2.25.0`, and it offers both sync and async clients along with Pydantic models. For the TypeScript app, install `@anthropic-ai/sdk` from npm, whose latest version is `1.25.0`. Bun is a supported runtime: the Anthropic TypeScript SDK works with Node.js, Deno, Bun, and browsers. The package names differ between the two registries, with a plain `anthropic` on PyPI and the scoped `@anthropic-ai/sdk` on npm. Both are general-purpose Messages API clients.